Ask what a Claude Managed Agents (beta) session is supposed to leave behind. If the answer is one deliverable, for example a valuation spreadsheet, a written report, a dataset or a pull request, then a plain `user.message` is not the recommended first event. A job like that can be described as a goal with gradeable criteria, which lets the harness iterate, grade and revise. The event to send first is `user.define_outcome`.